**Worked Example: A QBR Deck from Salesforce with Claude Slides**

Claude Slides is the deck tool within Claude Artifacts, Anthropic's feature for making content through a conversation with Claude. For presenting numbers, Artifacts can begin from a spreadsheet, a report, or a live connection to a CRM such as Salesforce or to data platforms, and it returns a dashboard or a deck. Anthropic illustrates the CRM route with a QBR deck covering a quarter's results.

**The request.** The user connects Salesforce and writes this prompt:

> Pull Q3 pipeline, closed-won, and churn for my accounts from Salesforce and make a 10-slide QBR deck for my regional leadership. Lead with the number against the target, then top wins, top risks, and next quarter's plan. Keep it to one chart per slide.

**The result.** In Anthropic's description, the deck opens with the number against target and continues with top wins, top risks, and next quarter's plan. It arrives ready to edit.

**Revising.** Changes to an artifact can be made directly on the canvas or on a phone. The user can also leave a comment for Claude or ask for the change in the conversation.

**Delivering.** Artifacts download into common file types, including PowerPoint, Google Slides, PDF, MP4, and HTML. Slides can also be sent to tools the user already works in, as can visuals, dashboards, and animations, and the work continues there.